**Q: Fast-growing tech company, Anthropic's dcf-model skill. What changes?**

Five things change. For high-growth technology companies, the dcf-model skill in Anthropic's financial-services GitHub repository, which builds discounted cash flow (DCF) valuation models, recommends:

- a longer projection period of 7-10 years;
- higher initial growth rates of 20-30%;
- significant margin expansion over time;
- a higher WACC of 12-15%, where WACC is the weighted average cost of capital;
- modeling unit economics, such as users and ARPU (average revenue per user).

For contrast, the same skill suggests a 3-5 year projection period and a WACC of 7-9% for mature or stable companies, so the high-growth case looks further ahead and uses a higher cost of capital.